Invoking an agent playground and reading a playground session correspond to the tools `agents__invoke_agent_playground` and `agents__read_playground_session`. Listing credentials and testing one correspond to `agents__list_credentials` and `agents__test_credential`, while `agents__list_models` is the model-listing tool in the same group. Each of the five names starts with `agents__`, and each comes with the Taktile connector, the Claude marketplace plugin for Taktile, a platform for automated decisions in financial services.